**Progress-update `thinking` blocks on Claude Fable 5.2**

Progress-update `thinking` blocks carry the text that Claude Fable 5.2 writes between tool calls, at most one before each call. Claude Opus 5 and Claude Opus 4.8 return that narration as `text` blocks. An interface that shows it on Claude Fable 5.2 first sets `thinking.display`:

- `"updates"` (in beta) returns the progress updates as text while reasoning stays hidden.
- `"summarized"` returns both.

It then renders the non-empty `thinking` blocks found between `tool_use` blocks.